Kenji, a QA tester, has several shortcuts saved in the Claude in Chrome extension for routine checks on a staging site. He used to have Claude Code list those shortcuts and start one from his terminal session. After updating, he finds that the tools for this are missing.

Claude Code 2.1.319 removed two tools from Claude Code's built-in Claude in Chrome tools: `shortcuts_list` and `shortcuts_execute`. They listed and started shortcuts saved in the extension. From that version on, neither is part of the built-in set.

If Kenji has prompts or notes that tell Claude Code to call `shortcuts_list` or `shortcuts_execute`, they refer to tools that version 2.1.319 no longer includes, and he needs to revise them.